**Q: Was J.Crew's Style Advisor already tailoring outfits to my past purchases on the day it launched?**

That was described as a future plan, not a launch feature. As of the November 12, 2026 launch, J.Crew planned over time to make Style Advisor, its Claude-based AI stylist on JCrew.com, more personal by tailoring suggestions to each customer's preferences and past purchases. J.Crew also planned to extend it to more markets and product lines, beyond the women's and men's styles in the U.S. that it started with. At launch, its stated role was helping customers find new outfit ideas and shop with more confidence.